A freelance developer named Tomás has been hired to put a calling panel inside a property management firm's customer records tool. He has the Zoom plugin for Claude, a partner-built plugin in Anthropic's knowledge-work-plugins GitHub repository, and he wants to know which of its skills the project will draw on.

The plugin's "Zoom Phone Smart Embed CRM Integration" use case lists four skills as needed:

- `phone` (primary)
- `zoom-oauth`
- `zoom-rest-api`
- `zoom-webhooks`

The list matches the parts that the use case combines: Zoom Phone Smart Embed, OAuth-authenticated Phone APIs, and webhook/event ingestion. Since `phone` is marked as the primary skill, Tomás starts there, and the guide points onward to `../../phone/SKILL.md` and `../../phone/RUNBOOK.md`.